**Questions administrators ask about overlapping Compose projects for an MCP tunnel**

These answers apply to an MCP tunnel in Claude Enterprise that runs on one Docker Compose host, with a proxy service (`mcp-proxy`) and a tunnel client service (`tunnel-client`).

*Why does an ordinary config change pause my host?*
The standard Compose deploy stops the tunnel client and creates both containers again. New requests aren't accepted until the open calls have ended and the replacement tunnel client has connected.

*Can one host avoid that pause?*
Yes, if the install meets the method's four conditions. You launch a second Compose project from the directory that the first one uses, and you stop the first only after the second is serving.

*Which project answers while both are running?*
Either one. From the moment the new tunnel client connects, a member's call can land on the old project or on the new project.

*My MCP servers use the tunnel project's Docker network. Does the method still work?*
No. The second project receives a Docker network of its own, so MCP servers that use the first project's network rule the method out. Deploy the standard way and accept the gap.

*Can I spread the steps across a few terminal windows?*
No. Every step runs in a single shell, opened in the install's deployment directory.

*What is the sequence?*

1. Make the change.
2. Start the new proxy.
3. Start the new tunnel client.
4. Test the new project.
5. Stop the first project.